A tooling engineer is choosing among fixture concepts. Two have simulation reports, and the third has only his own experienced estimate of stiffness. He hopes the tool that writes up his comparison will also run the missing simulation.

The `trade-study-report` skill in Claude for Manufacturing will not, because it does not run analysis. It reads scores that already exist and turns them into a ranked, defensible comparison. Those scores can come from three places: the variant manifest produced by the plugin's `design-space-explore` skill (a record of design variants and their results), a simulation report, or engineering judgment stated plainly as judgment.

That leaves him two routes. He can get the third simulation done elsewhere and supply the report, or he can provide his stiffness estimate as a score that is openly labeled as judgment.